Stagehands using a theater's prop-inventory assistant want to see what Claude is about to search for, as it forms, next to what Claude says. The theater has a Ruby web tool and a Go backstage utility, and both currently show prose only.

A streaming Claude SDK tool runner (beta), which runs tools automatically and emits events for each turn, carries two kinds of content: text and partial input JSON. Ruby exposes them as `Anthropic::Streaming::TextEvent` with `event.text` and `Anthropic::Streaming::InputJsonEvent` with `event.partial_json`. Given a `runner` from `client.beta.messages.tool_runner`:

```ruby
runner.each_streaming do |stream|
  stream.each do |event|
    case event
    when Anthropic::Streaming::TextEvent
      print event.text
    when Anthropic::Streaming::InputJsonEvent
      print event.partial_json
    end
  end
  puts
end
```

Go distinguishes the same pair by delta type inside an `anthropic.BetaRawContentBlockDeltaEvent`: `anthropic.BetaTextDelta` holds `.Text`, and `anthropic.BetaInputJSONDelta` holds `.PartialJSON`.